A failed request in which an executor model consults Claude Opus 5.6 for guidance can trace back to data retention. Claude Opus 5.6 calls for 30-day retention, except for organizations qualified to use it with zero data retention. An organization or workspace that falls short of this gets a failure even when the model is there only to advise. The cause is the Covered Model requirement, which applies to advisors in Claude Platform's beta advisor tool.